**Four thinking types compared**

In the beta Models API of the Claude platform, `BetaThinkingCapability` describes a model's thinking support. It has a `supported` boolean and a `types` field, whose type is `BetaThinkingTypes`. The `types` field has one entry for each of four thinking types, and each entry says whether the model accepts that type.

| Type | What it means, according to the API reference |
|---|---|
| `adaptive` | The model decides whether to think and how much. |
| `enabled` | Extended thinking, with a `budget_tokens` value that the caller sets. |
| `disabled` | Thinking is turned off. |
| `between_tools` | Thinking is turned off, and any short progress updates that the model writes between tool calls are returned as thinking blocks. |

The first pair differs in who controls the amount of thinking. Under `adaptive` the model makes that choice, while under `enabled` the caller supplies the budget.

The second pair shares a starting point, since both types switch thinking off. They also share a strict definition of a false value: the `disabled` entry is false exactly when a request that sends `disabled` gets a 400 from that model, and the `between_tools` entry is false exactly when a request that sends `between_tools` gets a 400 from that model. For either type, a request can still be rejected on other grounds, such as an effort level that the model does not allow with thinking off.

One rule is stated for `disabled` in particular: the entry is true on a model that does not support thinking.